`/claude-api latency-optimize` is a workflow for shortening the time a Claude API application takes per task, and it runs nothing billed until the user approves. When several timing runs are needed, it asks for one budget that covers them instead of seeking a yes before each run. If the user declines the spend, the work carries on with estimates. An unanswered request has the same effect on billing: no paid run takes place.